"A syntax error in one chart must NOT break the others," says a comment in the HTML report template of the earnings-preview-beta skill, from the S&P Global plugin in the anthropics/financial-services repository. To meet that requirement, the Chart.js data calls are kept apart and never share a script tag. Each one also has a try/catch wrapper whose catch clause writes a figure-specific message to the console. The comment names the arrangement "EACH CHART IN ITS OWN SCRIPT + TRY-CATCH". Figure 1's wrapper ends this way:

```js
} catch(e) { console.error('Figure 1 error:', e); }
```